**Every background session I dispatch from `claude agents` needs the same MCP config, extra directory and model. Can I set those once at launch?**

Pass them as flags to `claude agents`. In Claude Code 2.1.143 (May 15, 2026), the command accepted two groups of flags.

`--add-dir`, `--settings`, `--mcp-config` and `--plugin-dir` were applied both to the dashboard and to background sessions dispatched from it.

`--permission-mode`, `--model`, `--effort` and `--dangerously-skip-permissions` set defaults for sessions dispatched from the view.

For your case, start `claude agents` with `--mcp-config` for the MCP servers, `--add-dir` for the extra directory and `--model` for the model, and the sessions you dispatch from there pick them up.